The `messages` array of the Claude API does not demand strict alternation between `user` and `assistant`. Neighboring entries may share a role, and the API combines such a run into a single turn. The first message still has to be `user`. In this TypeScript example, the two user entries are treated as one user turn.

```typescript
const messages: Anthropic.MessageParam[] = [
  { role: "user", content: "Here is my draft: The meeting moves to Friday." },
  { role: "user", content: "Make it sound friendlier." },
];
```